The Admin API lets a Claude Enterprise organization read its enrollments in Claude Academy, Anthropic's site of courses on using Claude. An enrollment is the record of one member in one course. With that list, a learning management system or another in-house tool can display which members took each course and which of them completed it. Two limits apply: organizations that aren't on Claude Enterprise can't use the enrollments endpoint, and neither can Enterprise organizations that have HIPAA readiness enabled.